Take 200,000 tokens sent to Claude Fable 5. As ordinary input at $10 per million tokens, they cost $2. Read from the prompt cache at this model's $1 per million, they cost $0.20. Putting them into the cache is the more expensive step: $2.50 at a rate of $12.50 per million, or $4 at a rate of $20 per million. The lower of those two rates is the 5-minute cache write, and the higher is the 1-hour cache write.